**Q: Turned on Chat and Cowork unified this morning, the team has been using it all day, and analytics shows nothing. Bug?**

A delay is expected. New activity in the new unified Claude experience on Team plans can take up to two days to show up in the analytics dashboard, so today's chats and cloud sessions may not be visible yet. Check the Chat and Cowork unified page under Apps again in a day or two. Also note that each member's data on this line starts the day they first get access, so their earlier activity won't fill it in and stays under Chat or Cowork.